**If a bash tool call has `restart` set and no command at all, does Anthropic's orchestration mode example treat it as an error?**

It doesn't, because the Python handler tests for `restart` first:

```python
def handle_bash_block(block) -> tuple[str, bool]:
    if block.input.get("restart") is True:
        return "Shell restarted.", False
    command = block.input.get("command")
    if not isinstance(command, str) or not command:
        return "bash error: no command was provided.", True
    return run_bash(command)
```

The second tuple value is the error flag. Only without a restart does a missing, empty or non-string `command` produce the error. `run_bash` executes each call in a fresh subshell, whereas the `bash_20250124` contract describes a persistent session. For production, back the tool with a long-lived shell so that working directory, environment and `restart` behave as documented.